The Admin API grew considerably in version 1.77.0 (2026-09-30) of the Anthropic Go SDK. That release added Claude Enterprise analytics, per-user usage and cost reports, spend limits, RBAC groups and roles, and Plugins and Plugin Marketplaces. It also made the Organization API endpoints GA and allowed removing a plugin's org-wide installation setting. Version 1.78.0, released the same day, added the list spend limits endpoint.